**Timeline: a government purchase as Pursuit describes it**

Pursuit, a plugin for Claude that serves public sector sales teams, frames its product around the months before a government asks for bids. This timeline follows the claims in Pursuit's Claude marketplace listing, measured against the day a request for proposals (RFP) is posted.

**Six to eighteen months before.** No solicitation exists yet. Pursuit says this is the window in which it surfaces verifiable buying intent, and it presents that lead of 6-18 months as a way for sellers to generate more pipeline, the sales term for prospective deals in progress.

**Once an opportunity is found.** Pursuit says its work goes beyond signalling the opportunity. It states that it also routes opportunities into its users' workflows, with the aim that they are constantly generating pipeline. Among the plugin's listed tools, `preview-signals`, `run-play`, `radar-action` and `create-worksheet` sit alongside three whose names refer to research: `run-research`, `research-column` and `list-entity-research`.

**The months leading up to the posting.** In Pursuit's account, one vendor has usually been "in the room for months" during this period.

**The day the RFP posts.** According to the listing, the RFP is at this point usually "wired" for that vendor, an outcome that Pursuit describes as "favoring relationships over merit".